**Managed Agents additions in the Anthropic Ruby SDK**

Managed Agents support in the Anthropic Ruby SDK grew across four releases:

- 1.77.0 (2026-10-07) added `url_sources` to the `web_fetch` tool config.
- 1.78.0 (2026-10-09) added workflows, multiagent configuration and thread status filtering.
- 1.79.0 (2026-10-14) added `execution_identity` to agents.
- 2.4.0 (2026-11-02) added the session error types `tool_use_limit_reached_error` and `compaction_limit_reached_error`.